**Q: How do I turn on thinking for Sonnet 5.5, and where's the dial for how much it thinks?**

Thinking on Claude Sonnet 5.5 (model ID `claude-sonnet-5-5`) is adaptive, and two separate parameters are involved. `thinking={"type": "adaptive"}` enables it, and the `effort` value inside `output_config` controls how hard the model thinks. In the Anthropic Python SDK:

```python
import anthropic

client = anthropic.Anthropic()
response = client.messages.create(
    model="claude-sonnet-5-5",
    max_tokens=16000,
    thinking={"type": "adaptive"},
    output_config={"effort": "xhigh"},
    messages=[{"role": "user", "content": "What's the weather in Paris?"}],
)
```

Note that `effort` belongs in `output_config`, separate from the `thinking` dictionary. Because thinking is adaptive, the model may skip it entirely on easy requests at lower effort.